**Trailing versus forward, GAAP versus normalized: choices on the Equity Research Tear Sheet**

The equity-research reference file of the S&P Global plugin's tear-sheet skill (GitHub repository anthropics/financial-services) describes a dense snapshot for buy-side or sell-side analysts weighing an investment. Its emphasis falls on valuation, forward estimates, financial trajectory and analyst consensus, and all of its content is meant to back or test an investment thesis. Several of its instructions to Claude choose between two ways of presenting a number.

| Choice | What the skill requires | Stated reason or fallback |
|---|---|---|
| Trailing only, or trailing plus forward multiples | Forward multiples are mandatory when the tools provide them | Analysts value companies on forward earnings; without forward data, show trailing only with "Fwd estimates N/A." |
| GAAP EPS or normalized/adjusted EPS | Normalized/adjusted where available | One-time items can distort GAAP EPS, which is less useful for forward estimates |
| Empty rows or no analyst block | Omit the block when price target or recommendation data is unavailable | The figures must not be fabricated |
| A guessed consensus or none | Never estimate | Note "Consensus estimates not available." |

The EPS (earnings per share) choice applies to the Consensus Estimates table, which lists Revenue, EPS (normalized) and EBITDA under two columns, FY[year] Est. and FY[year+1] Est. The analyst consensus block sits beneath that table when the tools return the data and contains three rows: Mean Price Target, # of Estimates and Buy / Hold / Sell.

Partial consensus data is treated differently from none. A thinly covered company may have only revenue and EPS estimates, which the skill calls "still valuable." Consensus Estimates is dropped entirely only when no consensus data is available at all.